Under Claude Platform's data handling terms, the search results feature holds two eligibilities at once. The feature consists of `search_result` content blocks, each of which packages your own text with a source and a title so that Claude can cite it. It is eligible for zero data retention, although restrictions apply to Covered Models. It is also eligible for HIPAA readiness. The Covered Models qualification is attached to the zero data retention status, while the HIPAA status reads simply Eligible.